# Decision guide: which Claude apps gateway log lines need action

**`could not connect to Postgres at boot, attempt 1 of 3`.** Read the reason first. If it is `remaining connection slots are reserved`, use the next entry. Any other reason means the database couldn't be reached yet, and a gateway that goes on to finish booting needs nothing from you. Act when it exits with `could not connect to Postgres`: verify `store.postgres_url`, including that only one host appears in it, and verify the network path. Raise `store.connect_timeout_seconds` if attempts time out rather than being refused.

**`remaining connection slots are reserved` or `sorry, too many clients already`.** Act. PostgreSQL is refusing extra connections because the gateway's replicas together ask for more than the database has left for the gateway. The text turns up in a new replica's boot log or inside `postgres connection closed` warnings from running replicas. Size the connection pool so the total fits.

**`Postgres <version> is below the supported floor`.** Plan an upgrade. The gateway continues running, but the database is older than this gateway version supports. Upgrade the database, or, if it runs PostgreSQL 11, 12, or 13, you may upgrade the gateway instead.

**`ANTHROPIC_BEDROCK_BASE_URL is set in the gateway's environment, but the gateway does not read it`.** The same warning exists for `ANTHROPIC_VERTEX_BASE_URL` and `ANTHROPIC_FOUNDRY_BASE_URL`. Decide whether you meant that URL to be used, since model requests to that provider's upstreams without a `base_url` go to the provider's default endpoint. If you did, copy the URL into the `base_url` key of every upstream the warning names. If not, delete the variable.